**What the Validate Plugin Marketplace Repository report covers**

Validate Plugin Marketplace Repository (`POST /v1/organizations/plugin_marketplaces/validate_repository`), part of the Plugins API for Claude Enterprise organizations, answers with a report on a marketplace kept in a public GitHub repository. The report covers three things: whether `marketplace.json` is well-formed, which plugins a synchronization into claude.ai would skip along with the reason for each, and which plugins have warnings.